**`signature_delta`**

`signature_delta` (`SignatureDelta`) is the delta type that delivers a thinking block's `signature` in a Claude Messages API stream. It arrives inside a `content_block_delta` event just before the block's `content_block_stop` event. The `signature` is a string and an opaque value. Its purpose is to verify that Claude generated the block when the block is passed back to the API.